# Questions and answers: why Amazon Bedrock rejected a Claude Code request

**Where do the per-tool-group numbers in `/context` come from on Amazon Bedrock?**

They come from the Amazon Bedrock count-tokens API. The `/context` command in Claude Code submits the tool schemas, which are the definitions of the tools, to that API to obtain a token count for each tool group.

**All of my tool groups read 0 tokens. Is the count real?**

On versions earlier than v2.1.196 it is not. Those versions sent schemas containing fields that the count-tokens API doesn't accept, so Amazon Bedrock refused the counting request and every group displayed 0. Moving to Claude Code v2.1.196 or a later release fixes it.

**Why does `us.anthropic.claude-sonnet-4-6` fail after I set `CLAUDE_CODE_USE_MANTLE`?**

That variable directs Claude Code to Mantle, an Amazon Bedrock endpoint whose model lineup is separate from the standard Amazon Bedrock catalog. The string `us.anthropic.claude-sonnet-4-6` is an inference profile ID, and Mantle doesn't work with those. A `400` naming the model ID tells you Mantle isn't serving that model.

**My credentials are valid, yet Mantle returns a `403`. What should I look at?**

Look for an IAM action, an AWS permission name, in the error message. When a `bedrock-mantle:` action is named, grant it to your IAM identity. When no action is named, your AWS account lacks access to the requested model, and your AWS account team is the contact for requesting it.